On-demand compaction is a Claude API beta identified as `compact-2026-09-04`. It belongs to the server-side compaction and context-management shapes that the preserved-thinking check honours. That check runs on models such as Claude Haiku 5.5 and requires the conversation before each `thinking` block to match what the block's `signature` recorded. Without the beta, keep-tail compaction and background compaction have no natural append-only form, so their cost has to be measured and a mismatch setting chosen.